**Q: I run professional development for educators and have been asked to cover AI. Is Claude Academy only for individual learners, or are there courses for people who teach this?**

Claude Academy also serves instructors. Its AI Fluency collection has a "Teach and facilitate" group with two courses. "Teaching AI Fluency" consists of 7 lessons and 1 quiz. "AI Fluency for pK-12 Train the Trainer" is shorter, with 4 lessons. If the educators you work with teach at the pK-12 level, the Train the Trainer course names that audience in its title, while "Teaching AI Fluency" is the longer of the two and includes the quiz.